Agent Approval Check, the GitHub Action in anthropics/claude-code-action that requires human approvals on agent-authored pull requests, never checks out the branch of the PR it is evaluating. It reads PR metadata through the GitHub API instead. Although the example workflow runs on `pull_request_target`, the README states that the usual code-execution risk of that trigger does not apply for this reason.